**Four mistaken beliefs about Managed Agents tool settings**

**"`auto` is recommended, so it belongs everywhere."** In Claude Managed Agents, `auto` is the permission policy under which the server evaluates each tool call. The recommendation covers the built-in tools in `agent_toolset_20260401`. An `mcp_toolset`, which exposes an MCP server's tools, should stay on its `always_ask` default unless the user asks for fewer approvals. With `auto` there, calls to a third-party service can run while nobody reviews them.

**"Custom tools sit outside permission policies."** Policies reach custom tools just as they reach the agent toolset and MCP toolsets. The difference lies in who runs the code. Your application executes a custom tool, so your application has to honor the outcome. When the policy is `always_allow`, the call comes to you marked `allow`.

**"A toolset must spell out its settings."** The only required field is `"type": "agent_toolset_20260401"`. Two further fields are optional: `default_config`, which covers all tools, and `configs`, an array of exceptions for individual tools. Both levels take a boolean `enabled` and a `permission_policy`.

**"Per-tool config types force every codebase to rewrite `configs`."** Typed SDKs do treat each entry as one of eight union members, one per built-in tool and discriminated by `type`; `BetaManagedAgentsBashToolConfigParams` is the member for `bash`. Python, TypeScript and Ruby code that passes plain dicts or hashes containing just `name`, `enabled` and `permission_policy` is unaffected. This Python entry stays valid:

```python
{"name": "bash", "permission_policy": {"type": "always_ask"}}
```

The rewrite applies to Go, Java, C# and PHP code written for a single shared config type.